The cloud bill at Rafael's agency shows virtual machines still running days after the coding tasks that launched them ended. He has been shutting them down manually each Friday.

These are on-demand runners in a Claude Code self-hosted environment, a public beta on Team and Enterprise plans. By default, a runner started by the `spawn-runner` hook doesn't exit when its session's turn finishes, so the submitted workload keeps running. The hook makes runners exit by passing runner flags:

* `--release-idle-session-min 30` on every runner releases an idle session and exits; work the session hadn't pushed is gone.
* `--kill-session-after-min 480` on every runner limits session length, and belongs above the longest expected session.
* `--exit-if-unused-min 60` on standby runners, started for pre-warming requests, ends one that never takes a session.

The numbers are example values in minutes. Rafael should also remove each workload when its runner exits.